The Legal Builder Hub plugin, part of Anthropic's claude-for-legal GitHub repository, handles discovery and installation of community legal skills. It splits its work into two kinds of tools. Interactive commands, such as `/legal-builder-hub:registry-browser` and `/legal-builder-hub:skill-installer`, run when the user invokes them and are meant for the time spent working a matter. Scheduled agents run on a schedule instead, and their job is to catch what changes while the user isn't looking.